To make a command-line helper feel instant, a developer switched off the pause at startup that waits for external tool servers. On some runs the first reply still lags by a second or two.

In the Claude Agent SDK for TypeScript, that switch is `CLAUDE_CODE_MCP_STARTUP_WAIT_MS`, added in version 0.3.274 and passed via `env`. It bounds the first-turn wait for MCP servers that are still connecting, and `0` disables the wait.

Version 0.3.284 added an exception. Even with the variable set to `0`, the first turn still waits up to 2 seconds for connecting MCP servers that are named in `allowedTools` or by an `mcp_tool` hook. His configuration lists a ticketing server's tools in `allowedTools`, so on 0.3.284 or later a first-turn wait of up to 2 seconds for that server is expected behavior.